Electricians on job sites use a phone assistant in two ways. Up a ladder, they want a part number right away. Back in the van, they want a careful load calculation for a whole panel. The developer has been adding "be quick" or "think hard" to prompts.

Claude Models on Google Cloud (Anthropic managed), the Claude API that Anthropic runs and a Google Cloud project reaches, has dedicated controls for reasoning and speed. Fast mode, effort and turning thinking off are the ones to look at for part numbers. For panel calculations, thinking is available in adaptive, extended, interleaved and preserved forms. None of these carries a beta label.

Four related features are beta: per-message effort, task budgets, progress updates and thinking titles. Availability on the offering doesn't say which models support a feature, so the developer should confirm the app's model in the **Availability** section of each feature's page.